**Does your identity provider put its issuer in the redirect?**

Some authorization servers append their own issuer to the redirect that follows sign-in, and Keycloak is one of them. For an MCP server reached through a Claude Enterprise MCP tunnel, that behavior rules out split metadata, the method that rewrites the two OAuth metadata documents. So does lacking edit access to either document, having clients on your own network that read one to sign in, or preferring that they contain no tunnel hostnames. Each of these points to Tunnel OAuth configuration, the connector setting that holds the URLs.